`source.content_sha`, in the hillclimb v2 `state.json` used for Claude Platform eval reports, is a sha256 taken over the sorted (relpath, file-sha) pairs. It belongs to the optional provenance object, which the report shows as a grey header bar:

```ts
source?: {
  path:         string,
  n_files:      number,
  content_sha:  string,
  generated_at: string,
},
```

Here `path` is the relative path of the data directory, and `generated_at` is written in ISO 8601 format.